**Note to a new teammate: why our agent uses message threads and still logs every message**

Welcome aboard. You asked why the data-cleanup agent writes each message to our database when it already uses Claude's message threads, so here is the reasoning.

We adopted message threads, a beta feature of the Messages API, for speed. The agent runs long loops. Before threads, every turn re-uploaded the entire conversation, and the API had to validate and tokenize all of it from the beginning. Now the first request sends everything, each later request sends just what is new, and most of that processing is limited to the new turn. Requests are smaller, and the wait for the first token stays lower and more even as the conversation lengthens. Long-running agents like ours are the case the feature helps most.

A thread is not storage we can lean on, however. When a create request (the one that starts the thread) or a continue request (any later turn) succeeds, the response doesn't say whether the API stored that turn. We learn of a problem only on the next continue request. Our application therefore has to be the source of truth, with its own copy of every message and a way to resend the whole conversation, which is called a replay. That path should exist from day one.

You may notice that the Python SDK's thread helper also keeps the full conversation. It does, but only in memory, only while the helper object exists, and it saves that copy nowhere else. Our jobs sometimes span a deploy, so the conversation must outlive the process, and only the database copy does that.